**I assumed that connecting Shop Pay hands Claude my whole credit card number. How much does Claude Duet really see?**

Claude isn't given your full credit card number (the PAN) or your full bank account number. With Shop Pay, Shopify's wallet, connected, Claude Duet can see these details about your saved payment methods:

- the card type
- the last four digits of the card or bank account
- the nickname
- the expiration date

Your shipping addresses are visible to Claude Duet as well. When it pays, it uses a one-time card that works only for the purchase you approved. Shop Pay is available only in Claude Duet, a research preview for Pro and Max plans in the US.